**Worked Example: Catching Up on a Long Slack Thread**

Consider a hypothetical project manager who returns to Slack and finds that a planning thread has grown very long, with a huddle scheduled to settle what remains open. The steps below trace how the features described in Anthropic's case study on Slack would apply. All of them are enhanced by Claude models, for which the study gives no specific version.

*Step 1: condense the thread.* She uses Instant Summaries, which produces prompt conversation summaries of channels and threads. The summary highlights key decisions and action items and is tailored to her, so she can see what was agreed and what is still to be done.

*Step 2: note what makes this possible.* A long thread is a lot of text for a model to hold. The context window is the amount of text a model can consider at once, and the study names Claude's extensive context window as a technical advantage for Slack. It credits that capability both for processing lengthy discussions and for providing personalized tone and format in user interactions.

*Step 3: capture the huddle.* Slack's AI also acts as an intelligent assistant through its productivity-boosting tools. It can help her create detailed meeting notes from the huddle, and it can help her build a workflow if the team wants one.

*Step 4: place the time saving.* The study reports that summarization and recap features saved the average user 97 minutes per week, which is 1 hour and 37 minutes. Step 1 falls under summarization. The figure is an average, so it does not predict this manager's own result.